**Decision guide: quoting with rfq-to-quote when Fusion is not connected**

The `rfq-to-quote` skill in Anthropic's Claude for Manufacturing plugin turns a customer's request for quote into a priced job. Its step 7, the design step, normally builds an internal model of the customer's part in Fusion, the CAD tool, so the plant can estimate how long the part takes to make. A missing Fusion connection does not end the chain. Step 7 changes shape, and the internal sheet gets one line: *"Fusion not connected — no model built."* Every line still halts at Gate 3, the estimator's confirmation point.

**Choose a hand-entered feature list if hours should come from features.** The skill has Claude offer one, prefilled as intake read the inputs: from the drawing on path C2 (drawing only) or path B (drawing plus a different prior part's model), and from the text on path A (written specifications). Each feature carries its view, zone and reading basis, and the estimate is marked:

```
origin: hand_entered
cad_backend: none
document_integrity: not_applicable
```

The list goes to Gate 3 exactly like a model. Once it is confirmed, the feature path derives hours from it.

**Choose to skip step 7 if no geometry estimate is wanted.** The hours ladder, the order of bases from which hours are taken, then starts at whatever rung exists: recorded actuals, else first principles. The rung is labelled.

**Check whether the line needed a model at all.** A repeat part, or any line with a current-revision routing, has no model to show. At Gate 3 the estimator sees the operation list it would be priced from and the tolerance reading. Nothing is priced until the yes, which goes in the intake form's `gates_passed` because the line has no geometry estimate.